The `tres-asset-balance-validation` skill, included in the TRES Finance plugin for Claude Code, grades the delta between a TRES amount and the corresponding DeBank amount with one of three status badges. Match is green (`#22c55e`) and means a delta below 1%. Minor is orange (`#f59e0b`) and covers 1–10%. Major is red (`#ef4444`) and marks a delta above 10%.